AI Fluency for pK-12 Train the Trainer, a Claude Academy course for educators who facilitate sessions for colleagues, is based on the AI Fluency Framework. Two professors developed that framework: Prof. Rick Dakan of Ringling College of Art and Design and Prof. Joseph Feller of University College Cork. The course credits both of them in its acknowledgments.